**Where do I look for a history of changes to Claude's Slack setup? The channel object only shows me the current state.**

Use the Activity Feed. Changes to Claude Tag, which is Claude working as a teammate in Slack, record events there.

The channel object answers a different question. In the Claude Tag API (beta, for Claude Enterprise organizations only), a channel's `settings` field holds the values that the channel stores, `sources` names the level each stored value comes from, and `updated_at` is a single timestamp. Those fields describe the configuration as it stands now. Activity Feed events are what a change leaves behind, so look up which events a given change records when you're tracing what happened to a channel or workspace.